When someone says your Claude artifact invitation never reached their inbox, one cause is that they had no Claude account at the time. The fix has three steps: they sign up using the address you invited, you remove the existing invitation, and you send a new one. Claude doesn't reveal to the inviter whether an address has an account. A matching account is a requirement of beta email invitations, since the artifact can't be opened without it.